**Why one new credential is on everywhere and another is off**

An admin may save one credential and find Claude using it across all of Slack immediately, then save another and find it inactive in every channel. The difference is whether the service was already listed. A credential for a service with no existing entry turns on in all workspaces and channels at save time. One for a service, or a custom connector host, that is already present waits until places are assigned. Both behaviors belong to Claude Tag's **Claude's connectors** tab.